Every call from a veterinary clinic's appointment agent to its booking tool server fails, even though the developer can reach that server from a laptop on the office network. The clinic runs self-hosted Claude Managed Agents, and that server connects to no MCP server (the kind of tool server an agent calls) until one is allowed.

The fix has two parts. First, the developer adds the exact hostname, `booking.clinic.example.com`, to `mcp.allowed_hostnames`. Second, because that name resolves to a private address, it also goes in `mcp.private_hostnames`. Entries in the second list come from the first, and the second has no environment variable, so it can only be set in the YAML settings file.

On Docker Compose that file is `compose.config.yaml`. After the edit, the developer runs `docker compose restart cma-server` and checks that `docker compose ps cma-server` shows `healthy`.